# Lab exercise: find the two bugs in a first Managed Agents turn (C#)

This program uses the beta Claude Managed Agents API in the C# SDK. It should ask an existing session for a script and print the reply. Find the two defects. Tool calls are left out on purpose.

```csharp
var events = client.Beta.Sessions.Events;
await events.Send(session.ID, new() { Events = [new BetaManagedAgentsUserMessageEventParams
{
    Content = [new BetaManagedAgentsTextBlock { Text = "Write a script that reverses a file" }],
}] });
using var stream = await events.WithRawResponse.StreamStreaming(session.ID);
await foreach (var e in stream.Enumerate())
{
    if (e.Value is BetaManagedAgentsAgentMessageEvent message)
        foreach (var text in message.Content.Select(b => b.Value).OfType<BetaManagedAgentsTextBlock>())
            Console.WriteLine(text.Text);
    if (e.Value is BetaManagedAgentsSessionErrorEvent) break;
}
```

**Bug 1: the message goes out too early.** An event stream carries only what happens after it opens, so events produced between the send and the open never reach the loop. Move the `using var stream` line above the send. Keep `WithRawResponse` when you do. Plain `StreamStreaming` makes no connection until the code begins reading, so calling it first would fix nothing.

**Bug 2: the loop exits on the wrong signal.** A session error should be logged with `error.Error.Type.Raw()` while reading continues, because a session that gives up follows the error with an idle or terminated event. The real exits are a `BetaManagedAgentsSessionStatusTerminatedEvent` and an idle event whose stop reason isn't `BetaManagedAgentsSessionRequiresAction`. Record either one in a `done` flag, break on it, and check it after the loop:

```csharp
if (!done) throw new IOException("The stream ended before the turn did; reconnect.");
```

The printing code is already right. It unwraps each content block with `.Value` and keeps only the text blocks.